The team behind a recipe-planning app calls Claude through a Claude Console organization. Having heard from a friend that security check results can be pulled by script, one developer plans to chart them for that organization and to alert on sign-off changes.

Neither will work there. The feature is Security posture, the claude.ai page that compares an organization's settings with Anthropic's recommended security controls, and its data comes through the Compliance API. For a Claude Console organization, or an organization on any plan other than Claude Enterprise, the Activity Feed records no Security posture activities and the Security posture results endpoint returns 404.

A chart script would get a 404, and an alert job would have no activities to read. The data exists for an organization on Claude Enterprise when Security posture is available to it and its parent organization has the Compliance API enabled.